Between two appointments, a senior partner at a wealth firm has about a minute to look at her chat window. She wants the headline for her next review, without scrolling through a retelling of every performance table.

The `/pre-meeting` skill in Claude for Financial Advisors, Anthropic's plugin for Claude Cowork, addresses this with what it calls the "Summary-First Convention." Claude is told to open its reply with the Executive Summary from the prep file it has written. It must be the same summary, not a second one composed for chat, so what she skims matches what she later opens. After the summary, the instruction is short: "Then stop." The tables stay in the file, and Claude doesn't walk the advisor through material she can read for herself.